How often do developers accept or reject actions from Claude Code's Edit, MultiEdit, Write and NotebookEdit tools? How many sessions did they run, how many lines were added or removed, and how many commits and pull requests were made through Claude Code? An organization can answer all of these productivity and tool usage questions with the Claude Code Analytics API at `/v1/organizations/usage_report/claude_code`.